Prof. Joseph Feller (University College Cork) and Prof. Rick Dakan (Ringling College of Art and Design) are the developers of the AI Fluency Framework. Their framework is the foundation on which the Claude Academy course AI Fluency for pK-12 Train the Trainer is built, and the course credits both of them in its acknowledgments.